# Worked Example: A Non-Lawyer Closes GAP-001

This example follows the instructions in the gap-surfacer skill of the regulatory-legal plugin, from Anthropic's claude-for-legal repository. The user's configured Role is Non-lawyer, and the tracker holds 14 open gaps between regulations and company policies.

**Viewing the tracker.** The user runs `/regulatory-legal:gaps` for a status report. No gate applies, because status reports and tracking views are exempt. Since 14 exceeds the threshold of roughly 10 open gaps, the skill directs Claude to offer a dashboard with counts by severity, a timeline of gaps by due date, and a sortable grid showing owner, status and last-touched date. The same offer is made any time the user asks.

**Attempting the close.** The user then tries to close GAP-001. The skill directs Claude to ask whether an attorney has reviewed the matter and to hold the closure until it receives an explicit yes. The user says no, so the response is a brief for an attorney. It sets out the requirement, its source and the policy diff's finding, what the proposed resolution does and does not cover, residual gaps or ambiguity, open questions, what could go wrong, and what to ask.

**Completing the close.** After the review, the user confirms with a yes and submits:

```
/regulatory-legal:gaps --close GAP-001
Resolution: "Policy updated v2.3, approved [date]"
```

The status changes to closed, and the resolution and close date are recorded.

**Ending.** The output finishes with a next-steps decision tree, per `## Outputs` in CLAUDE.md, adapted to what was just produced. Its default branches (draft the X, escalate, get more facts, watch and wait, something else) are a starting point rather than a lock-in, and the lawyer picks.